**A Ruby migration change that no exception will reveal**

Waiting for an error will not uncover this one, so search the codebase for `betas:` on Models calls when moving Ruby code to Claude API version `2026-10-21`. The old form still runs without raising, but it has stopped setting the `anthropic-beta` header, on `client.models.retrieve` just as on `client.models.list`.

```ruby
# Before
page = client.models.list(betas: [beta])

# After
page = client.beta.models.list(betas: [beta])
```

Only the second form, on `client.beta.models`, delivers the beta headers.